**Telling a placement 400 from a binding failure**

An assistant reply ends in ordinary text, the harness appends an operator instruction directly after it, and the Claude API rejects the request with a 400. Searching for an edited earlier turn will not help, even on a model with preserved thinking such as Opus 5.5, because the check that ties thinking blocks to prior history is not what failed. The instruction sits in a forbidden spot. What precedes it has to be a user message, or an assistant message ending in a server-tool result; this is the placement rule for mid-conversation `role: "system"` messages.